Every week a platform engineer edits a list of commands that the company's coding agents may run, and every week something chained together still gets refused. She asks whether another company has escaped this chore.

Evan Magnussen, platform engineering manager at Garner Health, described the same cycle in Anthropic's August 7, 2026 article. Before auto mode in Claude Code, permission management meant tediously hand-curating approved command lists and watching piped commands get rejected. Auto mode has a classifier evaluate each action and block those that look potentially harmful.

Magnussen and most of his colleagues use auto mode in every session, from researching the codebase to managing external integrations through MCP. "We've built out a standardized software development lifecycle for the entire engineering organization that is really only possible because of auto mode," he said. He added that employees no longer have to monitor their agents for hours on end.